Volunteers at a food bank have spent weeks typing entries into a small sign-up tool built as an Artifact. The organization's IT contractor downloads the tool and cannot find any of those entries in it.

For any Artifact other than a Claude Doc or Claude Sheet, the Compliance API's Download Code Artifact Content endpoint (`GET /v1/compliance/apps/code/artifacts/{artifact_id}/content`) returns the latest version. With `multi_file_format=zip`, a latest version that has more than one file comes back as a ZIP archive of its files.

Some Artifacts keep content outside their versions' files, such as data saved while people use them and files uploaded separately from a version. A single-file download does not include that content. A ZIP archive includes it only if the archive's index, `files.json`, lists it. The contractor should request the ZIP and read `files.json`; entries that are not listed there are not in the download.